Keeping capacity available in a Claude Code self-hosted environment (public beta on Team and Enterprise plans) means bringing a runner back after every exit. Repeated exits just after launch call for a growing delay between attempts and an alert to a person. Production restarts belong in a new container or VM with a fresh disk. All of this is configured in the runner's supervisor, the system that restarts the runner process. The policy leaves out on-demand runners, because each has a single-use work order and must stay stopped.